Some advisor failures on the Messages API match none of the specific categories such as rate limits, timeouts or an oversized transcript. The beta advisor tool, which connects an executor model to a higher-intelligence advisor model, labels those remaining failures `error_code: "unavailable"`. That catch-all is easy to confuse with the case where the advisor model set in the tool definition is itself not available. That case has a dedicated code in the tool result, `error_code: "model_not_found"`.